**`allowedChannelPlugins`**

`allowedChannelPlugins` is an organization's own list of approved Claude Code channel plugins. An admin approves a custom channel plugin by including it there. The list replaces the default Anthropic allowlist, which consists of the channel plugins in `claude-plugins-official`; it doesn't add to that default. A channel is an MCP server that pushes events such as webhooks and chat messages into a Claude Code session. Channels are in research preview, and Team and Enterprise organizations must explicitly enable them.